Files API outputs created on self-hosted Claude Managed Agents 0.20.0 can't be served by an older release, so download the ones you need before redeploying it. With 0.20.0 still running, stop giving agents work, let sessions finish, and then download. After that, have clients stop sending the `self-hosted-files-2026-12-09` beta, because the old release can refuse it.